**Q: When a new model launches, can't I just look at its published scores to decide whether to switch?**

Those scores are a weak guide for you personally. The Claude Academy course AI Fluency for Scientists (beta) points out that new models come out often and that their public scores say little about your own work. It recommends building a personal benchmark, a repeatable way to measure whether AI is improving at the tasks you care about. The section "Set benchmarks for the progress that matters to you" walks you through this, and also has you decide in advance what you will do when AI does improve. With the benchmark in place, you can tell in minutes whether a new model is better at your work.